**Q: The installer claims "Claude Code does not support 32-bit Windows," but my PC is 64-bit. How can that be?**

The shell you opened may be 32-bit even though the machine isn't. The Windows Start menu has two PowerShell entries, `Windows PowerShell` and `Windows PowerShell (x86)`. The x86 one runs as a 32-bit process, and running the Claude Code install there produces this error on a 64-bit machine too. Close it, open the entry without the x86 suffix, and install again. The underlying requirement is real: Claude Code needs a 64-bit operating system, so a 32-bit edition of Windows isn't supported.